A volunteer at an astronomy club is finishing the README for a stargazing planner that he assembled by filling in forms in the browser. He wants one accurate paragraph on how the platform handles data, and he guesses that agents made by point and click follow separate terms.

They follow the same terms. An agent built in the Claude Console is a Claude Managed Agents agent, so that feature's data handling applies. Managed Agents is not eligible for HIPAA, and this holds for all of its sub-features. It is also not eligible for zero data retention (ZDR), with one exception: self-hosted Managed Agents under Legacy ZDR. The exception concerns ZDR only.

His paragraph can add that Managed Agents is in beta on the Claude API and Claude Platform on AWS, and that session transcripts persist until the developer deletes them.